Quoting make-to-order parts is an estimator's daily work, and he wants to know what the quoting step of Claude for Manufacturing (anthropics/claude-plugins-official) takes in, and whether he can supply his own geometry figures.

The `quote-build` skill consumes two handoff contracts in Chain 1, a contract being a file that fixes the data shape between skills. One is `intake-form.md`, emitted by `customer-inquiry-intake`. The other is `geometry-estimate.md`, emitted by the design step of `rfq-to-quote` or by an estimator by hand, so his own estimate is a listed route as long as it follows that shape. The geometry estimate, dated 2026-10-13, was the seventh contract. It was also the first emitted by a chain skill rather than an atomic one, because the design step that produces it belongs to Chain 1 itself.